Mei scripts the setup of her development folders and prefers to write configuration into files rather than click through menus. She has chosen a response style for Claude Code in one project and wants her setup script to record the choice.

Claude Code output styles, which are saved instructions that change Claude's role, tone, and output format, can be activated through settings. The key is `outputStyle`, and it goes in `.claude/settings.local.json`:

```json
{
  "outputStyle": "Explanatory"
}
```

Her script only has to write that key with the style she wants. This settings route is an alternative to the interactive ones in the CLI, which are selecting a style under `/config` or running `/output-style <style>`. That last command requires Claude Code v2.1.269 or later.